**Code Mode**

Code Mode is a Claude Code feature in which Claude writes JavaScript to call its tools. It was added in Claude Code 2.1.323 on November 12, 2026, and it arrived as experimental and opt-in, so it had to be turned on before use. The release also noted that Code Mode can be turned off for an organization.